Event filtering, as the WebSockets event reference of the Zoom plugin for Claude describes it, is the response to an app receiving too many Zoom events. Three options are suggested. The app can subscribe selectively, only to events it needs. It can filter in the handler, dropping events that don't match its criteria. It can also use multiple subscriptions, routing different events to different handlers.